The Dynatrace MCP Server is a plugin listed in the Claude marketplace on claude.com. It gives access to Dynatrace observability data, namely logs, metrics, problems and vulnerabilities, and it does so via DQL and Dynatrace Intelligence. Its listing carries a [DEPRECATED] label and the warning "This package is deprecated and no longer maintained." Users are directed to other Dynatrace tools instead: Dynatrace-for-AI + dtctl for local development, and the Dynatrace Remote MCP Server for agent-to-agent use cases.